Customers of Lena's live tutoring app say that the agent's long explanations take too long to appear, and she is willing to pay more for quicker output. Claude Managed Agents has an inference speed mode for this, `model.speed`. It is `"standard"` by default. The other value, `"fast"`, provides significantly faster output token generation at premium pricing.

Not all models support `fast`. An invalid pairing of model and speed is rejected at create time, so Lena finds out when she calls `POST /v1/agents` rather than later. That Claude API endpoint is in beta and needs `managed-agents-2026-04-01` in the `anthropic-beta` header. After a successful create, she can confirm the mode inside the `model` object of the returned agent:

```json
"speed": "fast"
```